The setup token of a Claude Enterprise MCP tunnel stays powerful until it's revoked or expires: during that time its holder can add a certificate authority (CA) to the tunnel or revoke one. An install that is up and running has no need for it. As soon as setup passes, ask an Owner to open the tunnel's page and revoke the token under **Setup tokens**. An HTTP forward proxy that intercepts TLS can read any setup token.